A small accounting product uses an agent to write short scripts that tidy exported ledgers. Nothing in that job involves the internet, and the developer would like to drop the browsing abilities while keeping shell and file access.

In Claude Managed Agents (beta), an agent should receive only the tools it needs. The prebuilt tools arrive together under the type `agent_toolset_20260401`, and its `configs` list switches individual ones off. Each entry names a tool and sets `enabled` to false. With the Python SDK:

```python
from anthropic import Anthropic

client = Anthropic()

agent = client.beta.agents.create(
    name="Ledger Helper",
    model="claude-opus-5-6",
    system="You write scripts that clean up ledger files.",
    tools=[
        {
            "type": "agent_toolset_20260401",
            "configs": [
                {"name": "web_search", "enabled": False},
                {"name": "web_fetch", "enabled": False},
            ],
        },
    ],
)
```

This agent has web search and web fetch disabled, and it can still write files and run bash commands.